**How MCP's SEP-2577 deprecates features without changing the wire**

SEP-2577, titled "Deprecate Roots, Sampling, and Logging", is a Standards Track proposal for the Model Context Protocol (MCP), created on 2026-04-14. Its status is Final, so it records the design as accepted, and the current MCP specification holds the authoritative requirements.

The proposal specifies three changes. It marks the deprecated features with `@deprecated` annotations in the schema, it adds deprecation notices to the documentation of each feature, and it makes no wire-level protocol changes during the deprecation period.

The schema work consists of JSDoc comments added in `schema/draft/schema.ts`. Every type, interface and union member stays in place. Among the annotated items are four capabilities, the fields through which a client or server declares what it supports:

| Capability | Purpose |
| - | - |
| `ClientCapabilities.roots` | Listing roots, the directories or files a server should operate on |
| `ClientCapabilities.sampling` | LLM sampling, in which a server requests a completion from the client |
| `ClientCapabilities.tasks.requests.sampling` | Task-augmented sampling sub-capability |
| `ServerCapabilities.logging` | Log messages sent by the server |

For human readers, the draft specification's Roots, Sampling and Logging pages each gain a `<Warning>` block at the top, after the title. It states that the feature remains fully functional in all specification versions released within one year of the deprecating release, and that each of those versions supports it for one year after its own release.

Capability negotiation works as before throughout this period. A client that supports roots or sampling, or a server that supports logging, SHOULD continue to declare the matching capability.